**I skipped a response from Claude, so my last message is still tool results, and now a slow tool has finished. Add another `user` message?**

Rebuild the existing one. In an async-tools loop on the Claude Messages API, when no response has been stored since the last results, new results join that message, and a newer result replaces the older one with the same `tool_use_id`. In Python:

```python
def add_results(results):
    if last_results:
        messages.pop()
    for result in results:
        last_results[result["tool_use_id"]] = result
    messages.append({"role": "user", "content": list(last_results.values())})
```

`last_results` is a dict that you clear whenever you store a response. Replacement is correct when a final result follows a call's first `"running"` result. Progress updates also have `status: "running"` and need different handling. This function also assumes the last message holds only results.